**Before and after: repairing the variants emitted by a hillclimb adapter**

A custom adapter for an invoice-extraction eval wrote this fragment of a `hillclimb/v2` `state.json`. Every example row already held an `accuracy` score in `examples[].results`.

```json
{
  "variants": [
    { "id": "v2", "metrics": { "accuracy": 0.91 } },
    { "id": "v1" },
    { "id": "baseline" }
  ]
}
```

Sorting newest first inverted the report. The first variant is treated as the baseline, so `v2` became the reference. With no `summary.best_variant`, the last variant is assumed to have won, which crowned `baseline`. The `0.91` did nothing, because `Variant.metrics` maps metric ids to numbers for summary-only metrics. A metric that appears in the rows is derived from them by the UI, and the map's value is ignored.

The repaired fragment:

```json
{
  "variants": [
    { "id": "baseline" },
    { "id": "v1", "target": "system_prompt" },
    {
      "id": "v2",
      "label": "Date rules",
      "description": "Adds date-format rules",
      "target": "skill",
      "change_rationale": "Dates were parsed **day-first**."
    }
  ],
  "summary": { "best_variant": "v2" }
}
```

A bare `{ "id": "baseline" }` is a complete variant, since `id` is the only required field. The `label` and `description` strings are optional, and so is `target`, which takes `"system_prompt"`, `"skill"`, `"tools"` or `"code"`.

The adapter's next improvement is to fill in `diffs`. For `v2`, the `incremental` list compares it with `v1` and comes from `change.patch`, while the `cumulative` list compares it with the baseline and is recomputed from snapshots. Each list entry holds two strings, `rel_path` and `unified_diff`. The markdown in `change_rationale` renders above those diffs.